An inventory of a payroll-software vendor's Slack setup turned up several groupings of service logins that Claude uses. The platform team wants one automated job to own all of them, including the grouping that appeared when the company configured on-call support.

These groupings are Claude Tag Bundles, which hold credentials for outside services. The Claude Tag API, a beta limited to Claude Enterprise organizations, lets a team's own systems add credentials and rotate secrets, but it can't change every Bundle. Some change only in claude.ai, and the Bundle that a Claude Tag on-call setup attaches is one of them. The job should leave that Bundle out of its changes, and a person should edit it in claude.ai. Since other Bundles can also fall in this group, the team should confirm which ones the API can change before assigning them to the job.